Suppose a cleanup script lists every credential in a Claude Tag Bundle and deletes the old ones through the Claude Tag API (beta, available only to Claude Enterprise organizations). The list call succeeds, yet one deletion comes back as `400`. If the error code is `credential_read_only`, that credential has `read_only` equal to `true`. The API lets you read it but refuses updates and deletes alike. The script can skip such credentials by checking `read_only` first, and someone can remove or change them in claude.ai.